**The Compliance API: feed data versus claude.ai content**

The Compliance API from Anthropic follows its own retention model, separate from the Legacy ZDR (legacy zero data retention) and HIPAA arrangements. Retention depends on the kind of data:

- **Activity Feed:** data is retained for 6 years.
- **Chats, files and projects from claude.ai:** content is kept according to the organization's retention policy, unless a user deletes it earlier.

That policy is set in claude.ai on the Data and privacy page, under **Organization settings**.